# How to resolve a missing dependency for a Claude Code plugin

When a Claude Code plugin declares a dependency that can't be satisfied, the plugin either fails to install or installs and stays disabled. These steps cover the case where the dependency is missing.

**1. Find the message.** A refusal during install arrives as the install's error message. A problem at load time appears on the **Errors** tab of `/plugin`. If all you have is `... still unresolved: <names>`, the named dependencies aren't met, and this shell command shows the individual errors to act on:

```shell
claude plugin list
```

**2. Install the dependency.** `Dependency "<dep>" is not installed` means a declared dependency is absent. Run this in your shell, or uninstall the plugin if you no longer want it:

```shell
claude plugin install <dep>@<marketplace>
```

**3. Register the marketplace if needed.** A marketplace is a catalog Claude Code installs plugins from. If the dependency's marketplace isn't registered yet, add it, then run `/reload-plugins` in your session. The reload installs the dependency if it can be resolved.

**4. Check for an `@synced` copy.** The `is not installed` message can include this text:

```text
"<name>@synced" is loaded from your claude.ai account but meets a marketplace dependency only for other claude.ai plugins
```

Here the dependency names a marketplace, while a plugin with the same name is loaded from your claude.ai account. Because the plugin declaring the dependency doesn't load from claude.ai, the claude.ai copy doesn't count for it. Run the same `claude plugin install <dep>@<marketplace>` command from step 2. The marketplace copy then loads in place of the claude.ai one.